**Q: Keyword matching misses support tickets that describe the same problem in different words. What technique compares text by meaning instead?**

You're describing text embeddings. An embedding is a numerical representation of a piece of text, and comparing those representations lets you measure semantic similarity, meaning how close two passages are in what they say.

That one measurement supports several kinds of task. Search uses it to find text related to a query. Recommendations use it to suggest items that resemble one another. Anomaly detection uses it to spot text that differs from the rest.

If you are building on Claude Platform, note that Anthropic does not offer its own embedding model. You get the vectors from an embeddings provider, and Voyage AI by MongoDB is one such provider.